Giving an agent memory in Claude Managed Agents (the fully managed agent harness on Claude Platform) took only the standard `managed-agents-2026-04-01` header from April 23, 2026, when that capability entered beta. Reorganizing a memory store had additional gates: an access request at https://claude.com/form/claude-managed-agents and the `dreaming-2026-04-21` beta header. That second capability, opened as a research preview on May 6, 2026, is Dreams.